`data_request:read:admin` is a classic OAuth scope, or app permission, in the Zoom Account group. According to the classic scopes reference in the partner-built Zoom plugin (`anthropics/knowledge-work-plugins`), it "Allows viewing and downloading data request information". Three APIs are associated with it: Get download link for data access request file, List data request history, and List downloadable files for export data request.